After reorganizing the folders of an internal Claude Code plugin, a platform engineer named Soo-jin found that its automatic actions had stopped. These actions are hooks, which a plugin runs on session events. She typed `/plugin` in a session, opened the **Errors** tab, and saw `hooks path not found: <path>`.

The message means that no file exists at `<path>`. Claude Code can also word the same problem as `Path not found: <path> (hooks)`, and `claude plugin list` in the shell shows these messages too.

Soo-jin has two ways to fix it. If the hooks file moved or the path has a typo, she corrects the path so that it points to the real file. If the path is right and the file is missing, she adds the file there. The similar-looking message `hooks path escapes plugin directory: <path>` is a separate error from these two.